**What is the Tabs connector in the Claude marketplace, and what would I use it for?**

It is an MCP connector, listed in the Claude marketplace on claude.com, that lets AI assistants like Claude query your billing, revenue and contract data held in Tabs. MCP stands for Model Context Protocol, the protocol through which the assistant reaches that data. Tabs describes itself with the tagline "Make complex revenue simple at scale." In practice you would add it when you want an assistant to look up contracts, invoices, payments or customer records in Tabs, using tools such as `contracts_get` and `invoices_list`.